Mercado Libre, which Anthropic's customer case study describes as the leading e-commerce and financial technology company in Latin America, operates in 18 countries. The company rolled out Claude Code across its engineering organization to make its developers more productive. Its aim was to ship faster by handing infrastructure upkeep to Claude, and that upkeep covered version migrations, dependency patches and test coverage across 40,000 microservices.